A script at an online auction house disables older Cloud KMS key versions across every Google Cloud project each quarter. A developer adding a new project asks whether the key on the Claude safety-data bucket can be swept up with the rest.

Exclude it. Customer-owned storage, in Enterprise Frontier Safeguards (beta), keeps a workspace's Sealed Safety Data in your own Google Cloud Storage bucket, and Anthropic's Terraform file creates both the bucket and the key that encrypts it. The bucket's objects would become unreadable if you disabled or destroyed that key, disabled or destroyed its versions, or removed the key's grant to Cloud Storage. Disabling is listed alongside destroying, so the script's gentler action is not safe either.

One related edit is also prohibited: don't change the bucket's default key.